**History-editing check: the always-enforced list**

The history-editing check, also called the preserved-thinking check, returns a 400 when a resent thinking block's system prompt, tool list or earlier messages have changed. For five Claude models there are conditions under which it reaches every account:

- Claude Fable 5.2
- Claude Mythos 5.2
- Claude Opus 5.6
- Claude Sonnet 5.6
- Claude Mythos 5.1, on the Claude API, Vertex and Foundry only

The first four carry no platform condition. Claude Mythos 5.1 is the single entry whose all-accounts enforcement is tied to where it's called.